**How to write a tool-use loop with context editing in the Anthropic Python SDK**

This loop follows the Claude Cookbook notebook "Cost Optimization on the Claude API" (August 9, 2026). Context editing, one of the notebook's levers for keeping multi-turn context from compounding, is requested through the beta interface. Call `client.beta.messages.create`, list `context-management-2025-06-27` in `betas`, and pass the edits in `context_management`.

The code relies on names that the notebook defines elsewhere: `SONNET` holds the Sonnet model ID, `TOOLS` the tool definitions, `TERMINAL` maps each verdict-giving tool to its verdict, and `execute_tool` runs a tool call. `system` and `messages` hold the system prompt and the opening user message.

```python
edits = [{"type": "clear_thinking_20251015"}, {"type": "clear_tool_uses_20250919"}]
verdict = None
for turns in range(1, 7):
    r = client.beta.messages.create(
        model=SONNET,
        max_tokens=4096,
        system=system,
        tools=TOOLS,
        messages=messages,
        cache_control={"type": "ephemeral"},
        thinking={"type": "adaptive"},
        output_config={"effort": "medium"},
        betas=["context-management-2025-06-27"],
        context_management={"edits": edits},
    )
    messages.append({"role": "assistant", "content": r.content})
    calls = [b for b in r.content if b.type == "tool_use"]
    for tu in calls:
        if tu.name in TERMINAL:
            verdict = TERMINAL[tu.name]
    if verdict or not calls:
        break
    messages.append({
        "role": "user",
        "content": [
            {"type": "tool_result", "tool_use_id": tu.id,
             "content": execute_tool(tu.name, tu.input)}
            for tu in calls
        ],
    })
```

1. Put all request settings in the one call. Prompt caching is the top-level `cache_control`, adaptive thinking is `thinking`, and medium effort goes in `output_config`.
2. Append the response content as the assistant turn, then collect its `tool_use` blocks.
3. Stop when a terminal tool has been called or the response contains no tool calls. The `range(1, 7)` bound also limits the loop to six turns.
4. Otherwise, answer with one user message that carries a `tool_result` block for each call, matched by `tool_use_id`.